**`anthropic-beta`, `anthropic-version` and the request body at a Claude Code gateway**

The `anthropic-beta` header, the `anthropic-version` header and the request body are three things an LLM gateway for Claude Code must forward unchanged. The requirement holds in both directions and applies to whichever product provides the gateway. Each of the three supports Claude Code features that break when the gateway fails to pass it through.